The Wix connector for Claude includes three site tools: ListWixSites, ManageWixSite and CallWixSiteAPI. They appear among the 12 tools on the connector's Claude marketplace listing, alongside five documentation search tools, two full-docs reading tools, WixREADME and SupportAndFeedback. Each of the three has "WixSite" in its name.